Turn Claude off first, then remove the channel: that sequence is what most organizations must follow in the Claude Tag API, a beta open to Claude Enterprise organizations only. Turning it off means setting `enabled` to false on the Slack channel itself, even if Claude was on there through an inherited setting. Only organizations with a restricted compliance configuration, such as zero data retention, may go straight to removal. Everyone else who skips the first step gets `400` with `slack_channel_enabled`.